**Q: To keep things simple I was going to put `/home` in `allowedWorkspaceFolders` for our Claude Desktop SSH hosts. Or `~` marked read-only. Any harm?**

Avoid both. `allowedWorkspaceFolders` lists the folders where Claude Desktop may start an SSH remote session, and it shouldn't include the SSH user's home or a folder that contains it, such as `/home`. The home holds SSH keys and shell startup files, and Claude can read those in a listed folder. Marking the home read-only doesn't solve it either: setting `mode` to `ro` on `~` doesn't keep Claude from changing those files. List the specific folders that users work in, such as `~/projects`.